# Effort controls in Claude Code: the model picker and the effort slider

Claude Code exposes the effort level in two interface elements, and each has a keybinding context of its own. A context names the place where a block of bindings in `~/.claude/keybindings.json` applies, and an action names what a key does there.

## The model picker

`ModelPicker` has three actions. Left runs `modelPicker:decreaseEffort` and Right runs `modelPicker:increaseEffort`, which lower and raise the effort level. The s key runs `modelPicker:thisSessionOnly`, which applies the highlighted model to the current session alone.

## The effort slider

Running `/effort` with no arguments opens a slider, whose context is `EffortSlider`. It has four actions, each with a minimum Claude Code version:

- `effortSlider:decreaseEffort` (Left) moves down to the next lower level. It needs v2.1.284 or later.
- `effortSlider:increaseEffort` (Right) moves up to the next higher level. It needs v2.1.284 or later.
- `effortSlider:toggleUltracode` (Tab) switches ultracode on or off for this session, in cases where the slider offers it. It needs v2.1.284 or later.
- `effortSlider:thisSessionOnly` (s) applies the focused effort level to this session only. It needs v2.1.257 or later.

Enter and Escape on the slider are fixed and cannot be rebound.

## How the two compare

The defaults match, with the arrows for effort and s for session scope, but the action names and contexts are separate. The s key also acts on different things: a model in the picker, an effort level on the slider. Someone who wants `h` and `l` in both places writes two blocks, and the second requires v2.1.284 or later:

```json
{
  "bindings": [
    {
      "context": "ModelPicker",
      "bindings": {
        "h": "modelPicker:decreaseEffort",
        "l": "modelPicker:increaseEffort"
      }
    },
    {
      "context": "EffortSlider",
      "bindings": {
        "h": "effortSlider:decreaseEffort",
        "l": "effortSlider:increaseEffort"
      }
    }
  ]
}
```